# Predict the output: three Claude responses, one Python loop

Suppose a Messages API request to `claude-opus-5-5` sets `thinking={"type": "adaptive", "display": "updates"}` and sends the `thinking-display-updates-2026-08-18` beta. That setting puts text in progress updates only, and reasoning blocks stay empty. A progress update is a brief note for the person watching the agent. It reports what Claude found and what it does next, it is not reasoning, and it comes directly before the tool call that it introduces.

```python
for block in response.content:
    match block.type:
        case "thinking" if block.thinking:
            print(f"Update: {block.thinking}")
        case "tool_use":
            print(f"Tool call: {block.name}")
        case "text":
            print(block.text)
```

Work out what the loop prints for each response.

**Response A** holds an empty thinking block, a thinking block reading "Tokens last an hour. Checking session.py.", and a `read_file` call. Two lines appear: `Update: Tokens last an hour. Checking session.py.` and `Tool call: read_file`. The guard `if block.thinking` fails on the empty block and no other case matches it, so it prints nothing.

**Response B** holds only a `read_file` call. The output is `Tool call: read_file`. Nothing is broken, because Claude Opus 5.5 can skip an update.

**Response C** holds a text block reading "Opening the next file." and a `read_file` call. The remark prints with no `Update:` prefix, and the tool line follows. Claude Opus 5.5 can write a short remark as text, which is why the `"text"` case matters in the middle of a task.

To ask for a note at every step, use a system prompt such as "Before each tool call, say what you found and what comes next." Keep handling B and C regardless. None of the three outputs shows reasoning. An app that wants it on screen should show a summary of the thinking.